Validation, meaning the work people do to verify vulnerability findings, is the new bottleneck in cyber defense, Anthropic argued in its November 30, 2026 announcement of Claude Mythos 5.2 in AWS GovCloud (US). Its reasoning is that this work grows as the volume of findings grows. Anthropic advises IT leaders to plan to increase validation and remediation capacity as they speed up vulnerability discovery.